**Q: We run several sandbox hosts. Am I right that `agentpolicy stop` in openshell-policy only affects the host I run it on?**

That's right. A stop in the openshell-policy reference (anthropics/claude-quickstarts) reaches as far as one sandbox host: that host's ledger, where the stop is recorded, and the NVIDIA OpenShell sandboxes that its gateway lists. The dispatcher on another host is untouched. So are the same agent's sessions on cloud environments, even when the stop's scope is every session of that agent. The command does send `user.interrupt` to the sessions of the running sandboxes it covers, but nothing is held, archived or revoked at the Claude Managed Agents API.